Five default branches make up the closing choice offered to a lawyer after an AI regulation gap analysis: draft the X, escalate, get more facts, watch and wait, or something else. They are only a starting point, since Claude is told to tailor them to the analysis it has just produced, and the lawyer makes the selection. This next-steps decision tree, which follows `## Outputs` in CLAUDE.md, closes the reg-gap-analysis skill in Anthropic's claude-for-legal repository (ai-governance-legal plugin).